**`title`, `readOnlyHint` and `destructiveHint` on connector tools**

`title`, `readOnlyHint` and `destructiveHint` are the tool annotations that Claude's Connectors Directory requires. Each tool on a submitted MCP server needs a `title`, together with whichever of `readOnlyHint` or `destructiveHint` applies to that tool. The rule covers every tool on the server. The developer portal at claude.ai/directory/manage flags any tool that is missing them, so authors check for them before submitting.